**Our team already reports from Triple Whale every week. If I connect Claude through the Triple Whale plugin, am I right that its answers come from our own data, in our timezone and currency?**

Yes, that matches what the Triple Whale plugin's listing in the Claude marketplace says. It states that every answer is grounded in your Triple Whale data and scoped to three things: your store, your timezone and your currency. The stated purpose of that scoping is that Claude "works from the same source of truth your team already trusts." By the listing's account, then, a question you ask Claude about a KPI or a channel is answered from the same Triple Whale data your team uses.